**Briefing for social media and local-listing teams: Windsor.ai in Claude**

**Subject.** Windsor.ai is a plugin in the Claude marketplace. This briefing covers what its listing says about reporting on social channels and publishing to them.

**Reporting.** Social and profile sources that can be queried include Instagram, Facebook Pages, LinkedIn Pages, YouTube, TikTok, Pinterest, Snapchat and Google Business Profile. Advertising and analytics data can be queried in the same chat, from Meta Ads (Facebook Ads), Google Ads, TikTok Ads, LinkedIn Ads, Microsoft Ads (Bing), Amazon Ads, Google Analytics 4, Google Search Console and Google Merchant Center.

**Publishing.** Instagram has the most detailed entry. The plugin publishes four post formats there (image, carousel, video and story) and handles comments in three ways (reply, hide or delete). For Facebook Pages, LinkedIn Pages and Threads, the listed action is publishing posts.

**Local listings.** In Google Business Profile the plugin can publish posts, reply to reviews, and update hours and listing details.

**Adjacent systems.** Changes can also be made to Klaviyo flows, Salesforce records, GoHighLevel contacts and invoices, and Amazon Seller Central listings.

**Gap to note.** YouTube, TikTok, Pinterest and Snapchat appear among the sources to query, but the listing names no publishing action for them.

**Control.** According to the listing, Claude asks for confirmation of each change before it runs.